Registering a Google Cloud Storage bucket for Enterprise Frontier Safeguards (beta) customer-owned storage can fail because of the organization's standing. When Anthropic's approval to use the feature is missing, the Admin API reports `grant_required`. If the feature isn't offered to the organization, the code is `organization_not_eligible`, and the accompanying `message` either states why or asks you to reach the Anthropic account team. Where Google Cloud Storage in particular is unavailable to the organization, expect `provider_not_allowed`. All three values appear in `error.details.error_code`.